**`auth.mcp_oauth.refresh.token_endpoint_auth`**

`token_endpoint_auth` is a required block within `auth.mcp_oauth.refresh` on the Anthropic Terraform provider's `anthropic_beta_vault_credential` resource. It offers three optional nested blocks: `client_secret_basic`, `client_secret_post` and `none`. Neither `client_secret_basic` nor `client_secret_post` can be added or removed in place, and `none` cannot be updated in place. Any such change destroys and re-creates the resource.

```terraform
token_endpoint_auth = {
  client_secret_basic = {
    client_secret_wo         = "example_client_secret"
    client_secret_wo_version = 1
  }
}
```